The export script for a fan fiction archive gives a count of restricted accounts that moderators know is too low. Its Python loop stops as soon as a batch looks small:

```python
if len(batch) < limit:
    break
```

That test is wrong for listing user profiles on the Claude API with `enforcement_status[]=restricted` and `enforcement_status[]=banned`, the filters that find profiles with open enforcement actions. A response might hold fewer profiles than `limit`, or none at all, while more pages remain. The list ends only when `next_page` is `null`, which Python parses as `None`:

```python
if next_page is None:
    break
```

An `if not batch` check has the same flaw, because an empty page can come before the end. The filter also needs requests without `user-profiles-2026-09-04` or an earlier user profiles beta in `anthropic-beta`, or it returns a `400`.